**Claude Code's OpenTelemetry exporter and prompt cache tokens**

The OpenTelemetry exporter in Claude Code reports prompt cache read tokens and cache creation tokens, broken down per user and per session. Read tokens are those served from the cache, and creation tokens are those written to it. Its role is visibility across an organization, whereas the `/usage` command summarizes caching for a single session.